**Q: I'm building a coordinator agent with the Anthropic Terraform provider. I figured I could list the same worker several times to get more copies, and add as many entries as I like. Is that how it works?**

No on both counts. In the `anthropic_beta_agent` resource, `multiagent.coordinator.agents` names the agents that the coordinator may spawn as session threads, and it takes 1–20 entries. An entry is an agent ID string, a versioned `{"type":"agent","id","version"}` reference, or `{"type":"self"}`, which allows recursive self-invocation. The entries have to point at distinct agents, and that is judged after `self` and the string forms are resolved, so a plain ID and a versioned reference to the same agent count as a repeat. The list can contain at most one `self`.